A payments company spins up a Slack channel for each outage. Responders want Claude in that channel to reach the same code repositories and services every time, and today an on-call lead works through a checklist to arrange it.

A Claude Tag Bundle fits. Claude Tag is Claude working as a teammate in Slack, and a Bundle is a named set of access to your tools. The Claude Tag API, in beta for Claude Enterprise organizations, attaches a Bundle to a Slack channel or to a workspace. The incident script can therefore attach the responders' Bundle to each new channel in place of the checklist.

The same API edits what a Bundle contains. It changes the Bundle's instructions, GitHub repositories, loaded plugins, service credentials, and allowed or blocked domains. When the company needs Claude to use a different repository, a script can make that change to the Bundle.